Birdwatchers use a phone app to log sightings, and everything is stored on the device. Its developer operates no server and wants users to log in with their Claude accounts.

For signing in with Claude, currently a Beta Service, the developer creates an OAuth app in the Claude Console and picks a client type. One question settles it: does the app have a back end, a server that the developer runs? A desktop, mobile, or CLI app with none is a public client, so this app qualifies. It sends no credential, and the client authentication setup is skipped entirely.

An app that does have a back end is a confidential client, and that server authenticates the app with a client secret or a signed JWT. Browser-only apps are treated separately: they need a back end added and use the confidential type.